**We use Claude Platform on AWS. I've seen the bearer-token curl for listing organization rate limits on api.anthropic.com. What does the AWS version look like?**

On Claude Platform on AWS, the request goes to a regional AWS host and is signed with SigV4 using your AWS credentials:

```bash
curl https://aws-external-anthropic.$AWS_REGION.api.aws/v1/organizations/rate_limits \
    -H 'anthropic-version: 2026-10-21' \
    --aws-sigv4 "aws:amz:$AWS_REGION:aws-external-anthropic" \
    --user "$AWS_ACCESS_KEY_ID:$AWS_SECRET_ACCESS_KEY" \
    -H "x-amz-security-token: $AWS_SESSION_TOKEN" \
    -H "anthropic-workspace-id: $ANTHROPIC_AWS_WORKSPACE_ID"
```

The path, `/v1/organizations/rate_limits`, is the same beta List Organization Rate Limits endpoint. `$AWS_REGION` appears in both the host and the signing string, the session token travels in `x-amz-security-token`, and your workspace ID goes in `anthropic-workspace-id`.